Audience Strategies, producer of the "State of Electronic Music" report, evaluated multiple AI models and chose Claude. Anthropic's case study gives three factors. First, Claude's extensive context window let the team process entire interview transcripts. Second, Claude Projects were shareable and held knowledge files live-linked to the latest version of Google Docs, which supported collaboration across a distributed team. Third, the team found that Claude's writing style felt human rather than artificially structured.